**The `anthropic.tool_use <name>` span**

`anthropic.tool_use <name>` is the OpenTelemetry span for a tool that the Claude API runs: a server tool such as `web_search`, or a tool from the Managed Agents prebuilt toolset such as `bash`. It is an API span only, emitted on Anthropic's side rather than by the SDK. On the Messages API it sits under the request's SERVER span, and in a Managed Agents session it sits under the turn span. API spans are in beta, are available on the Claude API only, and reach your backend through a destination registered in the Console.